Some of Claude Code's context window, the limited space for Claude's working memory, can go to tools that the current project never uses. The amount per connection is kept down by default: just the tool names and instructions are loaded, and a tool's complete details come in at the moment Claude needs it. That amount is still not zero, and every connection adds its share. To recover the space, review your MCP servers and think about switching off those unrelated to the project at hand.